The Claude API code execution tool is billed by execution time when it is used without `web_search_20260209` (or later) or `web_fetch_20260209` (or later). That time is tracked separately from token usage and has a minimum of 5 minutes. Each organization receives 1,550 free hours of usage per month. Usage beyond 1,550 hours is billed at $0.05 USD per hour, per container.